**Reading mid-session auth prompts in the MCP Inspector web client**

An expired or revoked token appears in the MCP Inspector's web client as a banner reading **Re-authentication required**. A request that needs additional scopes triggers step-up, shown as a dialog titled **Additional permissions required**, with the scopes listed and an **Authorize** button for confirmation. If you would rather see the server's `403` as an error than go through step-up, change that server's **Insufficient-scope response** setting.